A training coordinator is preparing to bring a large class of new inspectors onto Claude for Government. Her plan so far is to email the organization's owner a name each time someone reports that they cannot message Claude.

That approach works, because an organization's owner can assign a seat to a person whose **Account** tab says "No seat assigned." A seat is what allows someone to send messages, and its tier sets the person's usage allowance and permitted Claude models. Manual assignment by the owner is one of two options, since Claude for Government can also assign seats automatically. Before the class starts, the coordinator can raise automatic assignment with the owner, who manages the organization's users, seats, and settings.